**Q: I've run plenty of incident drills. Where is the planted evidence in the agent-sdk-workshop SRE scenario, so I can tell whether my agent found it?**

Look in two places. The mock alerts in the SRE agent breakout of `agent-sdk-workshop` include the timeline that leads to "deploy at 11:42 → error spike at 12:03". An agent that reads the alerts well should put the deploy before the spike and link the two.

The second clue is in the metrics. The breakout's `query_metrics` generates plausible time-series data, and it contains a deliberate anomaly in `checkout/error_rate`. When reviewing a run, check whether the agent cites the 11:42 deploy, the 12:03 spike and the anomaly in that metric.